**Q: I thought only the thinking block itself had to stay intact. I left it alone and just tweaked the wording of the user's first message, and Claude Sonnet 5.5 still rejected the request. Why?**

An intact block is not enough. On Claude Sonnet 5.5, a thinking block is also bound to its conversation prefix: the system prompt, the `tools` array and every earlier message. When `thinking.block_binding.prefix_mismatch_behavior` is `"error"`, the Claude API answers with a 400 if you replay the block after editing any of that.

Tiny edits count. In a Claude Cookbook test, appending " Thanks!" to the user's question was enough to trigger the rejection, although the thinking block was unchanged.

Accounts created on or after August 31, 2026 get this 400 by default. Older accounts can opt in with the `thinking-binding-controls-2026-08-01` beta header and the `"error"` setting.